Subtitles for a documentary archive are being translated by a new Ruby pipeline on Claude Fable 5.2. During a trial run, one segment was declined and left a gap. The developer had assumed another model would take over unprompted.

Refusal fallbacks on the Claude API are opt-in. A fallback names another model to handle a request that was refused, and without one the refused request simply stops. For that reason, new `claude-fable-5-2` code should include the server-side `fallbacks` parameter by default. In the Anthropic Ruby SDK it goes on the beta messages call with the beta header `server-side-fallback-2026-07-01`.

```ruby
response = client.beta.messages.create(
  model: :"claude-fable-5-2",
  max_tokens: 16000,
  fallbacks: [{ model: "claude-opus-4-8" }],
  messages: [{ role: "user", content: segment }],
  betas: ["server-side-fallback-2026-07-01"]
)
```

On providers without server-side support, `fallbacks` is left out and the SDK's `Anthropic::BetaRefusalFallbackMiddleware` retries instead.